A colleague's Python snippet is all that a Go developer at a freight-elevator maintenance firm has to work from. She capitalizes each name, types `client.Beta.Sessions.Create`, and the compiler reports that no such method exists.

Capitalizing is not enough, since the Go SDK for Claude Managed Agents (beta) renames several verbs under `client.Beta.*`:

| Python / TypeScript | Go |
| --- | --- |
| `create` | `New` |
| `retrieve` | `Get` |
| `stream` | `StreamEvents` |
| `mcp_oauth_validate` | `McpOauthValidate` |

Starting a session is therefore `client.Beta.Sessions.New`, and fetching the maintenance agent is `client.Beta.Agents.Get`. Following a session's events uses `client.Beta.Sessions.Events.StreamEvents`, not `Stream`. Other verbs do carry over with a capital letter, including `Update`, `List`, `Delete` and `Archive`. Go names for deployments and deployment runs are not yet documented and have to be looked up in the SDK repository.